The `repo` field of a `github` marketplace source identifies the GitHub repository that Claude Code fetches a plugin marketplace from. In the `claude plugin marketplace add` command and in the `extraKnownMarketplaces` setting, it has to name exactly one repository. The wildcard form `owner/*` fails in both places, though differently. `marketplace add` rejects it as not a valid `owner/repo` shorthand, while `extraKnownMarketplaces` treats it as literal text and the clone fails.

```json
{ "source": "github", "repo": "acme-corp/plugins" }
```